A frustrated subscriber writes three paragraphs of complaint, and buried in them is a question about a payment that did not process. The routing goal is to reach the payment problem, but a Claude classifier such as `claude-haiku-5-5` might respond to the frustration first. Telling Claude in the prompt when to weigh a customer's feelings and when to set them aside addresses this. The misclassification scenario is described as Claude prioritizing emotion over intent.